**MCP connector in the tool lineup**

The MCP connector sits with the server tools on Claude Platform, the group that requires no handler code in your application. MCP stands for Model Context Protocol. The connector's job is to connect to remote MCP servers from the Messages API, and using it means that a separate MCP client is not needed.